**I'm the engineer, not the account owner. Who do I have to ask for credentials to the Claude Tag API, and what exactly should I ask for?**

Ask your organization's primary owner. The Claude Tag API, released in beta on October 23, 2026, takes an Admin API key that the primary owner creates in claude.ai, with one of two scopes: `read:claude_tag` or `write:claude_tag`. Name the scope in your request, depending on whether your tool reads Claude Tag settings for Slack or changes them.

Two other conditions applied at release. Your organization has to be a Claude Enterprise organization, because Claude Platform (Claude Console) organizations had no access to this API. Calls to the `/v1/organizations/claude_tag/` endpoints also need the `experimental-claude-tag-2026-10-21` beta header.